# Questions and Answers: Agent State, Feature Flags and Upkeep in `.local.md` Files

These answers cover Claude Code plugin settings files, named `.claude/<plugin-name>.local.md`, as presented by the plugin-settings skill of the plugin-dev toolkit in the repository anthropics/claude-plugins-official.

**Can a settings file track an agent's work?**
Yes. The template `.claude/multi-agent-swarm.local.md` stores the agent's state in frontmatter, the YAML block at the top of the file:

```markdown
---
agent_name: database-implementation
task_number: 4.2
pr_number: 5678
coordinator_session: team-leader
enabled: true
dependencies: ["Task 3.5", "Task 4.1"]
additional_instructions: "Use PostgreSQL, not MySQL"
---
```

The markdown body below it spells out the task assignment under the headings Requirements, Success Criteria and Coordination.

**How are feature flags recorded?**
The template `.claude/experimental-features.local.md` names the enabled features in a YAML list under the `features:` key. Beside that list sit `enabled` and the boolean `experimental_mode`, where false means stable features only:

```markdown
---
enabled: true
features:
  - ai_suggestions
  - auto_formatting
  - advanced_refactoring
experimental_mode: false
---
```

**Should these files go into version control?**
No. Plugin settings are user-local, and the skill's instruction is to always list `.claude/*.local.md` and `.claude/*.local.json` in the project's `.gitignore` so that they are not committed.

**Why does an edited setting not apply right away?**
According to the skill's examples, hooks can't be hot-swapped, so changes require a Claude Code restart. A user may edit the file manually and then restart:

```bash
vim .claude/my-plugin.local.md
exit  # Exit Claude Code
claude  # Restart
```